Two questions are holding up Hana's redesign of an inventory screen for a bicycle shop: whether navigation belongs at the side or the top, and what happens to the product grid on narrower screens.

Both have a control in the design-playground template of the playground skill, which ships in the Playground plugin in the GitHub repository anthropics/claude-plugins-official. The skill builds playgrounds, single HTML files where controls drive a live preview. For layout structure, the template uses clickable cards, and its example options are sidebar-left / top-nav / no-nav. Hana would click each card and compare the arrangements in the preview. For responsive behavior, the template uses a viewport-width slider, which lets the user watch a grid reflow at breakpoints, the widths at which a layout changes. Dragging that slider narrower would show her how the product grid rearranges itself.